Halfway through adding an outbound proxy to a warehouse-forecasting system, an engineer scaled a deployment down to zero, looked away, and found it running again. His cluster is kept in line with a Git repository by Argo CD.

Installing `cma-egress`, the egress gateway for self-hosted Claude Managed Agents, on Kubernetes involves manual changes. One of them, for an environment that has already run sessions, stops the dispatcher while old sandboxes are deleted:

```bash
kubectl -n cma scale deployment cma-dispatcher --replicas=0
```

A tool such as Argo CD can undo those changes and restart what you stop. If one manages the deployment, turn off its automated sync before the install begins.

Two conditions must hold before the engineer turns sync back on. Everything has to be running again, and the tool's source, his repository, has to match what he actually deployed.